Before her insurance-quote chatbot launches on the Claude API, a platform lead must pick a tool for watching its requests. She wants a shortlist of vendors that already work with Claude.

OpenTelemetry tracing for the Claude API supplies that list. OpenTelemetry is a vendor-neutral standard for recording a request as a trace made of steps called spans. Anthropic names 19 partner platforms that receive these traces: Amazon CloudWatch Omni, Arize AI, Braintrust, Databricks, Datadog, Dynatrace, Elastic, Grafana Cloud, Honeycomb, Langfuse, LangSmith, Mixpanel, New Relic, PostHog, Pydantic Logfire, Raindrop, Sentry, Snowflake and Splunk.

The list is not exclusive, since any platform accepting the OpenTelemetry Protocol (OTLP) qualifies. To connect one through API tracing, someone with Admin permission adds a destination in the Claude Console or with the Admin API. Selecting a partner as the **Provider** makes the Console set a content limit that the partner accepts.